# Code review: a JavaScript model table for a Claude cost dashboard

The pull request adds this lookup for Claude API models, with prices in dollars per million tokens:

```javascript
const MODELS = {
  "Claude Fable 5.2":  { input: 8, output: 40, effort: "medium" },
  "Claude Opus 5.6":   { input: 4, output: 20, effort: "medium" },
  "Claude Opus 5.5":   { input: 4, output: 20, effort: "medium" },
  "Claude Sonnet 5.6": { input: 2, output: 10, effort: "medium" },
  "Claude Haiku 5.5":  { input: 0.10, output: 0.50, effort: "medium" },
};
const cacheRead = (name) => MODELS[name].input * 0.10;
```

**1. One default effort is wrong.** Effort is the parameter that steers how much a model with adaptive thinking thinks. Its Claude API default is `high` for Claude Fable 5.2. The other four rows are right at `medium`. Please allow an empty value as well, because a model with no listed default does not support the parameter.

**2. The cache read multiplier cannot be a constant.** Prompt caching reads cost 10% of the base input price only as the general rule. Claude Opus 5.6, Opus 5.5, Sonnet 5.6 and Sonnet 5.5 charge 5%, and Claude Fable 5.2, Mythos 5.2, Fable 5.1 and Mythos 5.1 charge 2.5%. As written, the function returns $0.40 for Claude Opus 5.5, whose real rate is $0.20. Store the share on each row:

```javascript
"Claude Fable 5.2": { input: 8, output: 40, effort: "high", readShare: 0.025 },
"Claude Opus 5.5":  { input: 4, output: 20, effort: "medium", readShare: 0.05 },
```

**3. Label the Haiku figures.** The base prices match, but Claude Haiku 5.5 is priced *from* $0.10 / $0.50, so the dashboard should show it as a starting price.

**4. No size columns are needed yet.** All five models have a 1M context window and 128K max output.